# The Analytical Limits of the alts-brief Skill

Claude for Financial Advisors is an Anthropic plugin of ready-to-run workflows for Claude Cowork. One of its skills, alts-brief, prepares a meeting-ready brief on a client's alternative investments ("alts"), such as private equity. The skill describes what the alts platforms (iCapital, Addepar and CAIS) have on record, and four of its limits keep the brief within that record.

The first limit concerns recommendations. The skill reports what is on platform and flags what needs attention. It does not suggest adding, dropping, or replacing a fund or manager.

The second concerns the future. Net asset value (NAV) and internal rate of return (IRR) appear only as actuals, as reported by the platform that holds them. Claude is told never to estimate future NAV, project IRR, or otherwise look forward.

The third concerns allocation simulations. A question like "what if we added 10% private equity?" is out of scope, and Claude is instructed to say that scenario modeling is outside the brief.

The fourth concerns recalculated or hypothetical performance. Requests such as "Recalculate IRR assuming a higher exit multiple" and "what will NAV be next quarter" are excluded, and the skill gives a reason. The metrics are the platform's computed figures, and re-deriving them under different assumptions "produces a number no system will stand behind." Claude's instruction in that case has two parts: say so plainly, and offer what the record does show.